Volunteers at an astronomy club run a small Python script that streams stargazing answers from Claude Opus 5.6. It saves every reply to the history, including one that a safety classifier stopped partway.

The Anthropic Python SDK reports that case, a streaming refusal, through `stop_reason`. Fetch the final message inside the `with` block, then branch after the block:

```python
client = anthropic.Anthropic()
messages: list[anthropic.types.MessageParam] = [
    {"role": "user", "content": "How do I align a telescope's finder scope?"}
]

with client.messages.stream(
    model="claude-opus-5-6",
    max_tokens=1024,
    messages=messages,
) as stream:
    for text in stream.text_stream:
        print(text, end="", flush=True)
    response = stream.get_final_message()

if response.stop_reason == "refusal":
    messages.pop()
    print("\n[This response was stopped. Try rephrasing your message.]")
else:
    messages.append({"role": "assistant", "content": response.content})
```

On a refusal, `messages.pop()` removes the declined user turn, which would otherwise keep drawing refusals from the same model, and the script prints a notice. Any other stop reason adds the reply as an assistant turn.